A developer who wants Claude Opus 5.5 to think more or less cannot do so by disabling thinking, because this model keeps adaptive thinking on at all times. What can be adjusted is thinking depth, starting from a default of `medium` on the Claude API. The control for that depth on Claude Opus 5.5 is the effort parameter.